**I'm new to all this, so sorry if it's obvious. A coworker told me the Zoho Desk plugin for Claude can send replies as well as pull up the back-and-forth on a ticket. Did she get that right?**

She did. For replies and ticket conversations, the Zoho Desk plugin in the Claude marketplace offers four MCP tools, which are the named operations the plugin gives Claude. Sending a reply is covered by sendReply. The retrieval side has three tools: getThreads, getThread and getTicketConversations. Threads come in a plural and a singular form, getThreads and getThread, and getTicketConversations is listed as a separate tool alongside them.